**How to build a Claude plugin from scratch**

A plugin is a group of files that can teach Claude a specific job. These steps apply on any paid plan: Pro, Max, Ultra, Team or Enterprise.

1. **Start the conversation.** Select Customize > Plugins > Add > Create with Claude. A conversation opens with a request already filled in.
2. **Describe the plugin.** One sentence is enough, for example: "I need a plugin for our customer success team." Claude then asks about your workflow, your tools, your standards and how you handle edge cases.
3. **Share what you know.** Your knowledge, judgment calls and repeatable tasks become skills, which are the knowledge and workflows that shape how Claude works. Your data sources become connectors, which link Claude to your tools. Hand over existing documents too, and Claude maps them to the relevant parts of the plugin.
4. **Show a finished deliverable.** Upload an example you were happy with, or point Claude to one in a connected drive. Claude takes the structure, emphasis and formatting directly from it.
5. **Save the result.** Claude presents the finished plugin as a file card. Select Save plugin to add it to your account.
6. **Read the files.** Looking through what Claude built can reveal gaps early.
7. **Run it on real work.** When a step is missing, the criteria need adjusting or the output format is wrong, tell Claude. It can update the plugin, and you then save the plugin again.